**Annotated code: turning Claude Admin API failures into advice (Python)**

An internal tool manages people in a Claude Console organization. Those requests are *sensitive actions*, meaning Admin API requests that by default need an access token rather than an API key. The function below takes the HTTP status and the parsed JSON body of a failed response and tells the operator what to do. The machine-readable code lives at `error.details.error_code`, and it may be missing.

```python
def advice(status, body, about_admin):
    details = body.get("error", {}).get("details") or {}
    code = details.get("error_code")

    if status == 403 and code == "api_key_sensitive_actions_disabled":
        return "An API key was sent. Retry with an access token."
    if status == 400 and code == "cannot_remove_last_rbac_role":
        return "Make someone else an admin first."
    if status == 400 and code is None and about_admin:
        return "Check credential and address, then try the Claude Console."
    return None
```

**First branch.** The server rejected an API key, and the same request should be resent with an access token.

**Second branch.** The change would have left the organization with no admin, so another person must receive the role beforehand.

**Third branch.** The caller sets `about_admin` for requests that invite an admin, grant the admin role, or change or remove an admin. Only some credentials may do those things. An access token from signing in with the `ant` CLI qualifies if the signed-in user is an admin, and with IP allowlisting on it must be used from a listed address. A token from a federation rule never qualifies, even with the `org:admin` scope. When the credential and the address both pass, the organization might not support managing admins through the API, which is why the message ends by pointing to the Claude Console.